**Attaching free-form labels to an agent in Terraform**

Sixteen pairs is the most free-form key-value data that one Claude Managed Agents agent can carry when it is defined with the Anthropic Terraform provider. Keys stop at 64 characters and values at 512 characters, and the values are strings. The contents are arbitrary; the documented example uses `{ foo = "bar" }`. This map is the `metadata` argument of the `anthropic_beta_agent` resource.